The completion summary of the clinical-trial-protocol skill (Anthropic's anthropics/healthcare repository) says: "This is a DRAFT protocol for planning and discussion purposes ONLY." It lists eight items required before study initiation:

- Biostatistician review and sample size validation
- Clinical expert review of study design and endpoints
- FDA Pre-Submission meeting or IND/IDE feedback
- IRB (institutional review board) review and approval
- Sponsor completion of all [TBD] items
- Legal and regulatory review
- Site investigator review
- Data safety monitoring plan finalization

IND is the drug pathway and IDE the medical device pathway.